**A leftover header is fine, a leftover setting needs checking**

Migrated Messages API code on the Claude API may carry two remnants from Claude Opus 5. One is the `fast-mode-2026-02-01` beta header, which Claude Fable 5.2 doesn't require and still tolerates. The other deserves more attention: it should stay only if the feature is available for the model you are moving to, and staying means measuring cost again at that feature's own prices. This second remnant is `speed: "fast"`, the setting for fast mode.